An equity analyst has spent months building a company model and is wary of letting anything check it. Her fear is opening the file afterward to find formulas rewritten without her knowledge.

The audit-xls skill has an explicit rule on this point. The skill, which belongs to the earnings-reviewer plugin in Anthropic's anthropics/financial-services repository on GitHub, instructs Claude on auditing spreadsheets and says: "Don't change anything without asking". The order it sets is "report first, fix on request."

In practice, Claude is told to deliver a findings table in which each problem has its sheet, its cell or range, a severity grade and a Suggested Fix column. The proposed correction is written in the report, and the workbook is to stay as it is until she asks. The analyst can read the suggestions, decide which she accepts, and request those fixes.